Parallel tool calls in the Claude API appear as several `tool_use` blocks in one response. A manual loop handles them, along with multiple tool definitions, by iterating over all of `response.content`, running each tool by name, and returning every `tool_result` block in one user message. In the Python SDK code below, `run_tool` is the developer's function that picks a tool from its name:

```python
tool_results = []
for block in response.content:
    if block.type == "tool_use":
        result = run_tool(block.name, block.input)
        tool_results.append({
            "type": "tool_result",
            "tool_use_id": block.id,
            "content": json.dumps(result),
        })

messages.append({"role": "assistant", "content": response.content})
messages.append({"role": "user", "content": tool_results})
```